**Decision guide: update, inspect or archive a Claude Managed Agents agent in Go**

An agent in Claude Managed Agents is a persistent, versioned object holding a model, system prompt and tools. The Go SDK manages it through the beta namespace `client.Beta.Agents`. Which call you need depends on the goal.

**You want different instructions for the agent.** Call `Update` on the existing agent ID. Supply the agent's version number in `Version` together with the changed field, here `System`. No version is ever overwritten, because the object is immutable per version: a changing update adds a new one.

```go
updatedAgent, err := client.Beta.Agents.Update(ctx, agent.ID, anthropic.BetaAgentUpdateParams{
    Version: anthropic.Int(agent.Version),
    System:  anthropic.String("You are a helpful coding agent. Always write tests."),
})
```

**You want the number of the version you just made.** No further request is needed. `Update` hands back the updated agent along with an error, so check `err` and then read the integer in `updatedAgent.Version`.

**You want to know when each version was updated.** List the versions. Each entry carries `Version` and `UpdatedAt`, and the timestamp prints in RFC 3339 form through `Format(time.RFC3339)`.

```go
iter := client.Beta.Agents.Versions.ListAutoPaging(ctx, agent.ID, anthropic.BetaAgentVersionListParams{})
for iter.Next() {
    version := iter.Current()
    fmt.Printf("Version %d: %s\n", version.Version, version.UpdatedAt.Format(time.RFC3339))
}
if err := iter.Err(); err != nil {
    panic(err)
}
```

**You want to archive the agent.** Use `Archive`, which takes the agent ID and an empty params struct.

```go
_, err = client.Beta.Agents.Archive(ctx, agent.ID, anthropic.BetaAgentArchiveParams{})
```